Reusing an earlier part's model for a quote works only if each difference from the customer's drawing can be made by changing a parameter that drives the model's geometry. A feature the old model lacks, a feature it has that the drawing does not, or a dimension outside any driving parameter means the approach does not fit that line. Even when it fits, the old model supplies only a shape: tolerances never come from the prior part, and all dimensions and tolerances cite the drawing's view and zone. These limits govern `rfq-to-quote` path B in Claude for Manufacturing's `adapt-prior-model.md`.